To draw a progress bar for an import of Claude events, a developer at a travel startup plans to pick apart the position marker in each response and guess how far along the job is.

The Compliance API does not support that. Its pagination cursors (`first_id` and `last_id`, sent back as `before_id` and `after_id`) and its page tokens (`next_page`, sent back as `page`) are opaque strings. Their internal format is not stable, and code that parses them will break without notice.

The importer should store each value exactly as received and pass it back unchanged, with no decoding, trimming, or rebuilding. For a progress display on the Activity Feed, it can count stored rows or show the `created_at` timestamp of the last activity it saved.